A test automation engineer wants to label a new exploratory testing session in TestDino with two keywords, auth and regression, and attach related issues. His first instinct is to write the keywords as one comma-separated string.

That is the wrong shape. When creating a session with `create_session` or updating one with `update_session`, the `tags` and `linkedIssues` parameters must be JSON arrays. The testdino-sessions skill, part of the TestDino plugin in the anthropics/claude-plugins-community repository, states this requirement for both create and update operations.

His keywords go into `tags` as an array:

```json
["auth", "regression"]
```

The related issues go into `linkedIssues`, also as a JSON array. The rule holds later too: if he edits either parameter through `update_session`, it must again be a JSON array.